**How to request an on-demand summary with the Claude API Python SDK**

On-demand compaction (beta) lets your code ask Claude to summarize a conversation when you choose. These steps make the request in Python with `claude-opus-5-6`.

1. Collect the conversation in a list typed `list[BetaMessageParam]`. The type is imported from `anthropic.types.beta`.
2. Call `client.beta.messages.create` with `betas=["compact-2026-09-04"]` and `compaction={"type": "summarize"}`.
3. Choose a generous `max_tokens`. The value limits the entire call, thinking included, so a long summary needs space. The code below allows 16,000.
4. Pass the system prompt and tools that the rest of the conversation uses. This conversation has neither, so none are sent.

```python
import anthropic
from anthropic.types.beta import BetaMessageParam

client = anthropic.Anthropic()

history: list[BetaMessageParam] = [
    {"role": "user", "content": "Help me name the entities for a recipe app."},
    {"role": "assistant", "content": "Start with Recipe, Ingredient, and Step."},
    {"role": "user", "content": "Good. Now suggest field names for Recipe."},
]

response = client.beta.messages.create(
    model="claude-opus-5-6",
    max_tokens=16000,
    betas=["compact-2026-09-04"],
    messages=history,
    compaction={"type": "summarize"},
)
print(f"Stop reason: {response.stop_reason}")
```

A completed summary prints `Stop reason: compaction`. The API summarizes each message in the request one time and sends back the `compaction` block by itself. No thinking accompanies it, and no reply does either, so the last user message about field names is folded into the summary and is not answered by this call.